Devon works on an in-house MCP client library. His team is adding a private add-on, and he needs two names: an identifier for the add-on and a new field in the filter that clients send to choose which notifications they receive.

Before picking them, he should know what the Model Context Protocol Events extension has claimed. Events lets a client subscribe to occurrences in an upstream system. Its proposal, SEP-3415 (created 2026-10-05, Final), reserves the label `io.modelcontextprotocol/events` for the extension. It also reserves the `eventsListChanged` field of the `subscriptions/listen` notification filter.

Devon therefore chooses a different label and a different filter field name for his add-on, and uses those two identifiers only when implementing Events itself. Since a Final SEP is a historical record, he checks the current MCP specification for later changes.